Asked to vet an AI research tool, a junior lawyer named Lucia finds only the vendor's list of prohibited uses and shares that page. The vendor-ai-review skill in Anthropic's ai-governance-legal plugin (claude-for-legal repository) treats such an acceptable use policy as useful context but not enough. It says what the customer can't do with the vendor's AI. It doesn't address whether the vendor can train on the customer's data, what its liability is for AI errors, or whether it gives notice when the model changes. The skill therefore tells Claude to ask Lucia, "Do you have the service agreement or AI addendum?" Had she shared no terms at all, Claude would be told to ask for the actual contract language: the AI addendum if there is one, or the main agreement with AI provisions highlighted.